A scheduled job is how you learn that a Claude Platform resource was edited without Terraform. If the Anthropic Terraform provider manages the resource, have the job run a normal plan, then give the refresh-only variant the same timing:

```bash
terraform plan
terraform plan -refresh-only
```

Together these scheduled runs are the recommended way to catch drift, meaning changes made outside your Terraform configuration.